**Subscription storage for MCP Events webhook servers**

The subscription store holds the webhook subscriptions that an MCP server matches against upstream events. MCP SEP-3415 (Events extension, created 2026-10-05) says that in-memory state with a TTL is sufficient for a single-process server. A horizontally scaled server, with several replicas behind a load balancer, needs shared state, so that any replica can match an incoming upstream event to subscriptions created on another replica. Redis with key TTL is the obvious fit, but it is illustrative and not normative, and any shared store with expiry works.